The `agent` field of a Claude Managed Agents session create request has three spellings, and each selects a different configuration:

| Value | Configuration that runs |
|---|---|
| `"agent_abc123"` | The agent's latest version |
| `{type: "agent", id, version}` | The one version named |
| `{type: "agent_with_overrides", id, version?, ...}` | The agent with settings changed for this session only |

The field is required, and every form refers to an agent that was created earlier.